If a company has never gone through an Anthropic verification program, one model on Claude Platform stays closed to it. That model is Claude Mythos 5.2. The restriction does not reflect a different underlying model: Mythos 5.2 is the same model as Claude Fable 5.2, and a specification or price quoted for either of them holds for the other as well.